Projects (beta) is a capability that custom roles can grant or restrict on Claude Enterprise plans. It gives a member the ability to use the new version of projects, in which Claude coordinates work across threads. The feature is in beta, and projects of this new version can't be shared. A role can grant it only when the feature is enabled at the organization level.